How many requests in an asynchronous Claude batch are still being worked on, and how many failed? Both answers come from the batch object itself, without iterating over individual results. Retrieve the batch from the Message Batches API and read the `processing` count while it runs, then `succeeded` and `errored` once it has ended. All three are properties of `request_counts`, shown here with the TypeScript SDK.

```typescript
const batch = await client.messages.batches.retrieve(messageBatch.id);

if (batch.processing_status === "ended") {
  console.log(
    `${batch.request_counts.succeeded} succeeded, ${batch.request_counts.errored} errored`,
  );
} else {
  console.log(`${batch.request_counts.processing} still processing`);
}
```